**Operations briefing: deploying a Zoom S2S OAuth automation service**

*What runs.* The service described in "Backend Automation with Server-to-Server OAuth", a guide in the partner-built Zoom plugin for Claude, is a cron job or backend process. It gets its token by way of a Redis cache and then calls the Zoom APIs with account-wide access.

*Where the credentials come from.* They belong to an app configured in the Zoom Marketplace with the type Server-to-Server OAuth. That app carries the scopes `meeting:write:admin`, `user:write:admin` and `report:read:admin`, and it yields an Account ID, a Client ID and a Client Secret.

*How it is deployed.* The guide's production setup is a docker-compose file with two services.

```yaml
version: '3.8'
services:
  redis:
    image: redis:7-alpine

  automation-service:
    build: .
    environment:
      - ZOOM_ACCOUNT_ID=${ZOOM_ACCOUNT_ID}
      - ZOOM_CLIENT_ID=${ZOOM_CLIENT_ID}
      - ZOOM_CLIENT_SECRET=${ZOOM_CLIENT_SECRET}
      - REDIS_URL=redis://redis:6379
    depends_on:
      - redis
```

Three of the four environment variables carry the Marketplace credentials. The fourth, `REDIS_URL`, points the automation service at the `redis` container on port 6379.

*Which alert to expect.* When the token helper `getZoomToken()` fails with the error `invalid_client`, the example code treats the credentials as invalid.

```javascript
try {
  const token = await getZoomToken();
} catch (error) {
  if (error.response?.data?.error === 'invalid_client') {
    logger.error('Invalid Zoom credentials');
    alertOps('Zoom integration broken - check credentials');
  }
}
```

The failure is logged, and the operations team is told to check the Zoom credentials.